**Some forked-skill and subagent messages never appear in my `stream-json` output. Could my Claude Code version be too old?**

It could. Forked skills are skills that run in a subagent, and their messages in the `claude -p` stream have minimum versions:

- A forked skill that Claude starts with the Skill tool from the main conversation needs v2.1.86 or later for its `tool_use` and `tool_result` blocks. Its first `user` message and its text and thinking blocks need v2.1.265 or later.
- Messages of subagents that a forked skill spawns need v2.1.275 or later, as do messages of forked skills started inside a subagent or another forked skill.
- Messages of a forked skill that you start by passing `/<skill-name>` as the prompt need v2.1.287 or later.